**Q: VPC Service Controls perimeter around our EFS project. What do we need to allow, and where's the list?**

The perimeter must allow the service accounts used by Enterprise Frontier Safeguards (EFS), the beta feature that stores retained prompts and responses in a Cloud Storage bucket in your project on Claude Models on Google Cloud (Google managed).

You can find those accounts in `cms-setup/accounts.tf` in the EFS Terraform module. They also appear in two sets of setup commands: the ones that link a Google Cloud project, and the ones that give access to your encryption key. Because VPC Service Controls can block setup, speak with your Anthropic account team before you begin. Your Google Cloud account team can help too.